**Two kinds of gap in the Claude Code status line JSON**

Data can be unavailable to a Claude Code status line script in two different ways. Some keys never appear unless a condition holds; `agent`, `worktree` and `session_name` are examples. Others are included with a `null` value, as `context_window.remaining_percentage` may be near the start of a session. A robust script treats each case on its own terms, using conditional access for the missing fields and fallback defaults for the `null` ones.

```bash
jq -r '.context_window.remaining_percentage // 100'
```